August 26, 2026 is the date of the update in which Anthropic reported that a beta announced on August 11, 2026 had reached general availability. Three Claude Cowork surfaces (desktop, web, and mobile) and two Claude Code surfaces (the command-line interface and desktop) were named as generally available. The feature in question was the coverage of those products by Claude's Compliance API.